Brief-section-drafter, a skill in the litigation-legal plugin of Anthropic's claude-for-legal repository, defines three inline markers and tells Claude to use them liberally while drafting:

```
[VERIFY: specific factual assertion]
[UNCERTAIN: specific legal proposition]
[CITE NEEDED: specific cite — fact/rule believed but cite not yet pinned]
```

`VERIFY` flags a factual assertion not confirmed against the record. `UNCERTAIN` flags a legal proposition not confirmed against current authority. `CITE NEEDED` flags a fact or rule believed to be true whose citation has not yet been pinned down. The skill states that a draft with unresolved markers is not final.